A team that wants Claude in a Slack channel to follow standing guidance writes it as Claude Tag custom instructions, a plain-text field on the **Slack**, workspace or channel scope. Reusing guidance already kept in claude.ai by linking the channel to it isn't possible. The claude.ai feature in question is Projects: a channel can't be aimed at one, and a Project's knowledge and instructions go unread by Claude in Slack.